A graduate student, Ingrid, understands the benchmark numbers for Anthropic's updated web search but cannot picture what the model does differently. She wants a description from someone who has used it.

Gareth Jones, Product and Research Lead at Quora, the company behind the multi-model platform Poe, gave one when Anthropic announced dynamic filtering on February 17, 2026. Speaking of Claude Opus 4.6 with dynamic filtering, he said: "The model behaves like an actual researcher, writing Python to parse, filter, and cross-reference results rather than reasoning over raw HTML in context." His account names the language, Python, and three jobs that the code performs: parsing, filtering and cross-referencing. It fits Anthropic's description of the feature, in which code processes search results first and only relevant material is loaded into the context window, the text the model reads at once.